"Prompt engineering" is a section of the Claude Academy course Claude with Amazon Bedrock, placed right after the quiz on prompt evaluations. It begins with a lesson that shares the section's title, then covers four techniques in lessons called Being clear and direct, Being specific, Structure with XML tags and Providing examples. The quiz on prompt engineering ends the section.